**In other languages I remember installing one package and pointing it at a cloud endpoint. For Claude in Rust, can I keep the plain `Client` and expect cloud support to be compiled in?**

Cloud support in the Claude API Rust SDK is opt-in, one platform at a time. Every supported platform has a Cargo feature, which is a compile-time switch on the `anthropic` crate, and you enable the one you need. For Amazon Bedrock, the command is:

```bash
cargo add anthropic --features bedrock
```

Each platform also comes with a dedicated client, found under the `anthropic::platforms` module, and that client is the one to use for the platform. The setup for a given platform is in the crate's source at `src/platforms/<module>/mod.rs`. Because the SDK is in beta, a minor release such as 0.1 to 0.2 can change these interfaces.